A new in-house lawyer keeps hearing engineers say some licenses force them to publish "a little" source and others "a lot," and he wants a working map. The `oss-review` skill in the ip-legal plugin of Anthropic's claude-for-legal repository sorts these copyleft licenses, which impose source disclosure, into two buckets.

Weak copyleft covers LGPL-2.1, LGPL-3.0, MPL-2.0, EPL-1.0, EPL-2.0 and CDDL. Their disclosure obligation works at the file level or library level, and the linking rules vary from license to license. Strong copyleft covers GPL-2.0, GPL-3.0, AGPL-3.0, OSL and, depending on the version, EUPL. These require broad source disclosure, and AGPL extends the obligation to network use. The bucket matters for routing too: the skill sends anything classified as strong copyleft to an attorney before the dependency ships or the code is released.